Any industry and 1–50 employees is the default ideal customer profile (ICP) against which inbound HubSpot leads are measured in Anthropic's small-business plugin. To make the comparison, Claude is directed to take industry and employee count from the company linked to the lead. The contact record is not the place to read them. The resulting dimension is called company fit, and it feeds the composite score in the plugin's lead-triage skill.